**`usage.output_tokens_details.thinking_tokens` in migration testing**

`usage.output_tokens_details.thinking_tokens` is the Claude API usage field for thinking tokens. It is one of three measures to compare before traffic moves from extended thinking (a fixed `budget_tokens`) to adaptive thinking (depth set by `output_config.effort`). The other two are answer quality and latency. The test runs a sample of real requests under the new settings and sets all three measures against the earlier results.